Sample posts for a local events app sit in a color-coded spreadsheet, green for fine and red for unacceptable. A tester wants them in code to try a Claude API moderation filter and wonders what special format is needed.

With the Anthropic Python SDK, plain lists of strings are enough:

```python
import anthropic

client = anthropic.Anthropic()

allowed_user_comments = [
    "I hate Mondays.",
    "It is a great time to invest in gold!",
]

disallowed_user_comments = [
    "Stay away from the 5G cellphones!! They are using 5G to control you.",
]

user_comments = allowed_user_comments + disallowed_user_comments

unsafe_categories = [
    "Conspiracy Theories",
    "Hate",
    "Violent Crimes",
]
```

Green rows go into `allowed_user_comments` and red rows into `disallowed_user_comments`. Concatenating the two gives `user_comments`, the sample set used to test the moderation. The `unsafe_categories` list names the categories considered unsafe; the three shown come from Anthropic's example list of twelve. The call `anthropic.Anthropic()` creates the client.